# Worked Example: Researching a Local Gift with the Benevity Connector in Claude

Priya lives in Denver, subscribes to Claude Pro, and wants to give to a group that helps people without housing. She uses the Benevity connector, which gives Claude access to Benevity's database of nonprofits and is available on paid Claude plans.

**Step 1: Enable the connector.** As an individual user, she goes to **Settings > Connectors**, selects **Browse connectors**, finds and selects **Benevity**, and follows the instructions to enable it.

**Step 2: Research local charities.** Her first prompt names a need and a city:

```
What community organizations serve homeless populations in Denver?
```

Had she started from an interest and a wider region, a prompt like "Find nonprofits working on ocean conservation in the Pacific Northwest" would have served for interest-based discovery.

**Step 3: Look closely at one organization.** After picking a candidate, she moves to pre-donation research, substituting the group's name for the bracketed text:

```
Tell me about the mission and programs of [organization name]
```

The profiles available through the connector contain mission statements, program descriptions, and geographic focus, so she can compare what the organization says it does and where it works against her goal. Direct website links are provided as well.

**Step 4: Give.** This step happens outside Claude. The Benevity connector supports research only, and a donation cannot be made through it. Priya follows the link to the nonprofit's website and donates there directly.